Constitutional classifiers appear in Anthropic's guide "Zero Trust for AI agents" as a mitigation technique that can also be applied during training. The advice is conditional: it addresses organizations that are developing their own models. For them, the guide says, such techniques can be used to develop specifically trained large language model (LLM) guards, which monitor both input and output.